**Q: Creating an environment doesn't send any conversation to the model. Are those calls treated differently from session calls for retention and HIPAA in Claude Managed Agents?**

They are treated the same. The data handling terms for Claude Managed Agents (beta) name three endpoints, and environments are one of them:

- `/v1/agents`
- `/v1/sessions`
- `/v1/environments`

A request to any of the three is not eligible for HIPAA. It is also not eligible for zero data retention (ZDR), with one exception: self-hosted Managed Agents under Legacy ZDR. The terms are listed per endpoint, so a call that sets up an agent or an environment has the same status as a call that runs a session.